Fatima, a finance analyst, inherited a dashboard panel about inactive Claude Code cloud sessions. Before quoting it, she needs to know what each number means and whether it covers machines configured differently.

The panel comes from a Claude Code self-hosted environment, in public beta on Team and Enterprise plans, where runners execute sessions on the company's hosts. It runs this Prometheus query:

```text
sum by (ccr_session_id) (claude_code_cost_usage_total)
and on (ccr_session_id)
label_replace(
  claude_code_self_hosted_runner_session_idle_seconds > 600,
  "ccr_session_id", "cse_$1", "session_id", "session_(.*)"
)
```

Each result stands for one session that has been idle for over ten minutes. Its value is the cost in US dollars that the session's Claude Code process has counted so far. The query works at any runner `--capacity` setting. If Fatima's colleagues want a different Claude Code metric for those sessions, they replace `claude_code_cost_usage_total` with it.